Per-message effort (beta) lets one Claude Fable 5.2 conversation move between effort levels without losing the prompt cache. Effort sets how much the model thinks and how many tokens it uses. The feature is enabled with the `mid-conversation-output-config-2026-07-01` header. A typical use is to plan and iterate with the model at `medium`, then raise the level for the long, unattended part of the job. Availability depends on the platform, so confirm that yours supports it before building on it.